A Secret Manager read is a `GET` call, so a block that lets Google Cloud `GET` and `HEAD` reads through (along with BigQuery queries and jobs) won't stop it unless the other block types are listed too or the value is `all`. The same block leaves six AWS calls open, all S3 and only on a bucket's or access point's own host: `GetBucketLocation`, `ListObjectsV2`, `ListObjects`, `HeadBucket`, `HeadObject`, and `GetObject`. In the `SELF_HOSTED_AGENT_PROXY_BLOCK_DANGEROUS_CLOUD_CALLS` variable of the self-hosted Agent Proxy for Claude Code, this type is named `read-only`.